Noor, a data analyst whose company uses Amazon Bedrock, wants to experiment in a Python notebook with letting Claude call her own functions. Facing an empty first cell, she wonders what groundwork belongs there before she writes any date or reminder logic.

The tool use setup in the Claude with Amazon Bedrock course offers a pattern. Its notebook cells first create a `boto3` client for `bedrock-runtime`. They then define three helper functions: `add_user_message`, `add_assistant_message` and `chat`. These helpers are defined in the notebook itself.

Noor can lay out her notebook the same way, with the client first and the helpers after it. From there she writes a tool function, a plain Python function executed when Claude needs additional information, describes it with a JSON Schema, calls Claude with that schema, runs the tool on request and provides the results back.